Before recommending a travel add-on to colleagues, an office administrator who arranges team outings wants to know exactly which actions it gives Claude. He is looking at the Viator app in the Claude marketplace on claude.com, which lets users discover and book tours, attractions and experiences from Viator's catalog. Its listing names the tools, meaning the individual functions that the app provides, and there are two:

```
get_experience_details
search_experiences
```

As the names indicate, `search_experiences` is for searching experiences and `get_experience_details` is for getting the details of an experience. His colleagues would use the app through natural language, saying where they are going and what interests them, and they could narrow results by destination, dates, price range and categories. He can report that these two tools are the only ones named on Viator's listing.